"Where is the switch for reusing repeated context?" asks a developer at a coffee roaster. He has just built a supplier research agent on Managed Agents, and he remembers adding a special field to the shop's older order-help bot, which calls the Messages API.

The feature is prompt caching, and usage differs by product. On Managed Agents it is always on, so the research agent needs no opt-in. Its cache entries use a 5-minute lifetime by default, and cache reads and writes show up in the session's usage, which is where he can confirm the activity.

The order-help bot follows the other rule. Messages API requests must opt in with `cache_control`, placed either at the top level of the request for automatic caching or on individual content blocks as explicit breakpoints.